**Q: Zoom IM directory groups: scopes for create, read, update, delete and list?**

The granular OAuth scopes reference in the Zoom plugin (Anthropic's knowledge-work-plugins repository, `partner-built/zoom-plugin`) pairs each Zoom API endpoint with its scope. For IM directory groups it gives these base names:

- Create a group: `contact_group:write:group`
- Retrieve a group: `contact_group:read:group`
- Update a group: `contact_group:update:group`
- Delete a group: `contact_group:delete:group`
- List groups: `contact_group:read:list_groups`

None of them is listed bare. Each takes either an `:admin` or a `:master` suffix, so the full scope for creating a group is `contact_group:write:group:admin` or `contact_group:write:group:master`. Listing is the one operation whose name differs in shape, using `list_groups` in place of `group`.